**Anything sneaky I should ask a teammate about their eval runner before I start iterating on our Claude app?**

Ask about retries. Before hill-climbing, meaning repeated rounds of changing the app and rerunning a fixed eval, the `/claude-api hillclimb` flow has you learn whether the runner retries failed cases. If the answer is yes, follow up on three fields: which attempt's grade lands in the results, which attempt's transcript, and which attempt's usage. You need those answers to apply the default strict scoring, where a pass obtained only on retry is a fail unless the app's owner decides otherwise. They also tell you whether retry attempts are visible in cost accounting.